After a week of checking a client's campaigns, an agency account manager named Tomás has a pile of confirmed problems and a meeting on Friday. His client wants to know what should be done and what evidence supports each step.

TikTok Ads Optimizer - Automations.app, a plugin in the Claude marketplace, includes a skill for this stage: `tiktok-ads-action-plan`. Its listing describes it this way: "Turn verified TikTok campaign findings into an evidence-backed optimization plan and review checklist."

The input is findings that have been verified, which Tomás already has. The output has two parts, an optimization plan backed by evidence and a checklist for review. Like the rest of the plugin's 11 agent skills, this one is read-only. Tomás adds the plugin with the "Add to Claude" button on its marketplace page.